**Logging what Claude called and what it answered, in TypeScript**

To trace tool activity in the TypeScript Claude Agent SDK, sort the messages from `query` by their `type` field. Assistant messages hold content blocks at the doubled path `message.message.content`. Result messages with subtype `"success"` hold the final answer in `message.result`. Among the content blocks, the tool calls are those typed `"tool_use"`, and their `name` and `input` are the values to log.

```typescript
// inside the for await loop over query()
if (message.type === "assistant") {
  for (const block of message.message.content) {
    if (block.type === "tool_use") console.log(block.name, block.input);
  }
} else if (message.type === "result" && message.subtype === "success") {
  console.log(`A: ${message.result}`);
}
```